# Decision guide: which Claude API beta webhook event should raise an alert?

The Claude API's beta webhooks identify each event by a `type` string. Start from the condition you want to hear about, then check whether another event reports the recovery.

**A session has reached its budget.** Watch `session.budget_reached`, whose object type is `BetaWebhookSessionBudgetReachedEventData`. It gives you `session_id`, `organization_id`, `workspace_id` and `id`.

**A credential in a vault failed to refresh.** Watch `vault_credential.refresh_failed` (`BetaWebhookVaultCredentialRefreshFailedEventData`). The credential is in `vault_credential_id`, and the vault that owns it is in `vault_id`; `organization_id`, `workspace_id` and `id` are present too. The other three credential events have those same fields and report lifecycle changes: `vault_credential.created` (`BetaWebhookVaultCredentialCreatedEventData`), `vault_credential.archived` (`BetaWebhookVaultCredentialArchivedEventData`) and `vault_credential.deleted` (`BetaWebhookVaultCredentialDeletedEventData`). None of the four is a recovery event.

**An external key stopped working.** Open the alert on `external_key.failed` (`BetaWebhookExternalKeyFailedEventData`) and close it on `external_key.recovered` (`BetaWebhookExternalKeyRecoveredEventData`), which means the key works again. Pair the two by `external_key_id`, an ID of the form `ekey_...`.

**An External Storage bucket failed Anthropic's check.** Open on `external_storage.failed` (`BetaWebhookExternalStorageFailedEventData`) and close on `external_storage.recovered` (`BetaWebhookExternalStorageRecoveredEventData`), which means the bucket passes the check again. Pair them by `external_storage_id`, an ID of the form `estrg_...`.

**Choosing where the alert goes.**

| Event family | Can route by workspace? |
|---|---|
| Session budget | Yes |
| Vault credential | Yes |
| External key | No, it has `organization_id` and `id` but no `workspace_id` |
| External Storage | No, it has `organization_id` and `id` but no `workspace_id` |

In every case prefer the resource-named field to `id`, which is deprecated.